**Q: I've constructed a `MerchantAgent` from the `commerce-agents` repo. How does my server run one turn and get the output to the browser?**

Keep one `MerchantSessionState` per session, since it holds provenance and approval marks. Build a `MerchantSessionContext`, stream the turn through `to_sse`, and update memory once the reply is done:

```python
from commerce_common.streaming import to_sse
from merchant_agent import MerchantSessionContext, MerchantSessionState

state = MerchantSessionState()
session = MerchantSessionContext(session_id=sid, merchant_id=mid, operator=who)
async for event in agent.stream_turn(messages, session, state):
    send(to_sse(event))
await agent.update_memory(messages, session)
```

Here `messages` is the conversation so far, ending with the operator's message. The extraction inside `update_memory` runs on `memory_model`. Whatever you pass as `operator` is stamped on the changes that the session stages.